# Design note: releasing prompt changes with agent versions in Claude Managed Agents

**Context.** A service written with the Claude Agent SDK constructs `ClaudeAgentOptions(...)` (TypeScript: `options`) on each run. Its instructions come from `system_prompt` (TypeScript: `systemPrompt`) and from a hierarchy of `CLAUDE.md` files. The service is moving to Claude Managed Agents, a beta feature under the header `managed-agents-2026-04-01`.

**One instruction string.** A Managed Agents agent has a single `system` string, and it takes the place of both the SDK prompt option and the `CLAUDE.md` hierarchy. The C# and Go SDKs spell the field `System`, and Ruby uses `system_`.

**One-time setup.** The per-run options object gives way to a single `client.beta.agents.create(...)` call in Python, equivalent to `POST /v1/agents` or `ant beta:agents create`. From then on the definition is persisted and versioned on the server. The environment is likewise created once, and many sessions reuse both.

```python
environment = client.beta.environments.create(
    name="weather-env",
    config={
        "type": "cloud",
        "networking": {"type": "limited", "allow_package_managers": True},
    },
)

session = client.beta.sessions.create(
    agent={"type": "agent", "id": agent.id, "version": agent.version},
    environment_id=environment.id,
)
```

In this Python code, `agent` is the object that agent creation returned, and the session refers to the two shared resources through `agent` and `environment_id`.

**Release process.** Any update that alters the agent yields a new version on the server. The `version` key above pins a session to one of them. Promoting a revised `system` string means pinning new sessions to the newer version, and rolling back means pinning them to an earlier one. Pinning makes both moves possible without a deploy.